Who runs the code when Claude calls a tool through the Claude API? The answer sorts every tool into one of three groups. If the application runs it and the developer also wrote its schema, it is a user-defined client tool. If the application runs it against a schema that Anthropic published, it is an Anthropic-schema client tool. If Anthropic does the running, it is a server-executed tool. Two of the three groups therefore leave execution with the developer, and only the last moves it to Anthropic.